Models API is the name of the Claude API feature for looking up information about a model programmatically. With it, a developer's code can ask what limits a model has and which capabilities it offers. Anthropic points to it from the reference links for Claude Sonnet 5.6 (`claude-sonnet-5-6`), and its documentation is found at https://platform.claude.com/docs/en/api/models/list. A person can read a model's specifications on its overview page, whereas this API gives software a way to query limits and capabilities directly.